Before a museum's membership site lets visitors log in with their Claude accounts, its director asks the web developer a question: "Is there a separate contract for this, and what exactly would we be using?"

The developer can answer from the feature's status. On Claude Platform, signing in with Claude is a Beta Service, meaning prerelease software. Two things govern it. One is the museum's agreement with Anthropic, such as the Commercial Terms of Service (https://www.anthropic.com/legal/commercial-terms). The other is the Service Specific Terms (https://www.anthropic.com/legal/service-specific-terms). Those are the texts to put in front of the director.

The developer should add what prerelease implies in practice: the feature might not be suitable for production use, and its endpoints, parameters, and behavior can change during the beta.